**Q: Zoom Meeting SDK, Windows, Custom UI: how do I show one particular participant's video?**

Use a normal element, which is tied to a specific user. Create it in the video container with `VideoRenderElement_NORMAL` and cast it to `INormalVideoRenderElement*`. The Custom UI example in the Zoom plugin, part of Anthropic's knowledge-work-plugins repository, then subscribes the element to a user ID, sets 360p resolution, shows it, and places it in a gallery strip:

```cpp
IVideoRenderElement* pNormElement = nullptr;
err = pVideoContainer->CreateVideoElement(&pNormElement, VideoRenderElement_NORMAL);

INormalVideoRenderElement* pNormal =
    dynamic_cast<INormalVideoRenderElement*>(pNormElement);

pNormal->Subscribe(userId);
pNormal->SetResolution(VideoRenderResolution_360p);
pNormal->Show();

int elemWidth = windowWidth / galleryCount;
RECT r = { i * elemWidth, galleryTop, (i+1) * elemWidth, windowHeight };
pNormal->SetPos(r);
```

Here `i` is the participant's index in the example's loop, and the rectangle `r` gives that tile its slot in the strip.